`AnthropicGoogleCloudClient` is the C# SDK client for Claude Models on Google Cloud (Anthropic managed), and `googlecloud.NewClient()` is its Go counterpart. Both are in beta. Each resolves Google credentials and builds the base URL from the project, location and workspace ID.

C# install:

```bash
dotnet add package Anthropic.GoogleCloud
```

Go install:

```bash
go get github.com/anthropics/anthropic-sdk-go/v2/googlecloud
```